**Proving that Claude can reach a bucket**

Tomás, a data engineer at a bike-share operator, wants one quick test showing that Claude in Slack can reach Cloud Storage before analysts depend on it.

Claude Tag's Google Cloud identity connection, which gives Claude Google access through a short-lived token, has a connectivity check for this. The check reads a bucket's metadata, so the identity needs the `storage.buckets.get` permission on the bucket, and `storage.googleapis.com` must be under the connection's **Allowed hosts**.

Tomás starts a new thread in a channel where the connection applies, since a direct message won't work. He sends this prompt, replacing `example-reports` with a bucket the identity can read:

```text
@Claude Connectivity check for this channel's Google Cloud connection. Please run exactly:

curl -sS -o /tmp/resp.txt -w '%{http_code}' https://storage.googleapis.com/storage/v1/b/example-reports

and tell me the HTTP status code it prints, then paste the contents of /tmp/resp.txt.
```